**Our test script starts a fresh Claude Managed Agents session on every run. What should the cleanup step at the end send, using plain cURL?**

Have it issue an HTTP `DELETE` against the session's own URL, `https://api.anthropic.com/v1/sessions/$SESSION_ID`. The session ID in the path identifies what to remove, and the request has no body. That URL is also the one you read session details from with a GET, so `-X DELETE` is what makes it a deletion. Send the common Managed Agents headers with it, among them the beta header `anthropic-beta: managed-agents-2026-04-01`.

```bash
curl -X DELETE https://api.anthropic.com/v1/sessions/$SESSION_ID \
  -H "Content-Type: application/json" \
  -H "x-api-key: $ANTHROPIC_API_KEY" \
  -H "anthropic-version: 2026-10-21" \
  -H "anthropic-beta: managed-agents-2026-04-01"
```